When a Claude Managed Agent has to read something that requires a login, the launch-your-agent skill pairs a connector with stored credentials. Credentials are set up through `POST /v1/vaults` and `/credentials`, and the session or deployment receives them by way of `vault_ids` at creation. An agent offered inside the founder's own product leads the skill toward a vault-per-user pattern. The connector half is declared in `mcp_servers[]`, and the skill's map lists the combination as MCP servers + Vaults.